**`SessionStore` is a mirror in the Claude Agent SDK**

`SessionStore` copies an agent's session transcripts to shared storage such as S3, Postgres or Redis, and it acts as a mirror rather than a replacement for local storage. The Claude Agent SDK always writes to the local disk first and mirrors afterward. If a mirror write fails, the SDK emits `mirror_error` and the agent continues without interruption. A failed copy to shared storage therefore shows up as `mirror_error`, not as a stopped agent.